Nobody at the web agency wrote a role called "contrast reviewer", yet such a helper appeared while their agent audited a client's site for readability, and it flagged nearly every button. The team would like to know what standing instructions the helper had.

With dynamic workflows in Claude Managed Agents (beta), the workflow that the agent writes can define agents of its own. Each one runs in a thread, a separate event stream with isolated context. For an agent that the workflow defined, the system prompt it was given is in the `system` field on the thread's `agent`. Reading it takes no paid turn.

The team reads that field for the reviewer's thread, then the `agent.thread_message_received` event on the thread's own stream for its first input. How the workflow used the reviewer's findings is a question for the workflow text, which costs a paid turn to request.